"AI Fluency for builders" is a course on Claude Academy. Its audience is builders, a term the course uses for product people, designers and makers. The course opens with a lesson titled "Welcome to AI Fluency for builders", which takes 15 minutes. That lesson includes a 4-minute video, "Introduction to AI Fluency for builders", which explains what AI Fluency means in practice and previews the 4D Framework of Delegation, Description, Discernment and Diligence.